The Default Attack Surface Reduction stage of the Claude Security plugin's attack-surface-analysis skill sets both a breadth requirement and an evidence requirement. Claude is told to track every code path at the scale of the whole codebase, and every claim still needs a recorded reachability trace, the actual code path from a named entry point to the candidate code. Candidates whose trace cannot be completed are unproven: they are excluded from all counts and listed separately.